Lab notebooks pile up, and a research assistant writing a Python server with fastmcp wants her cleanup tool to get a yes or no before it erases them, even in apps that cannot show a prompt.

Elicitation, the MCP (Model Context Protocol) feature that pauses a tool call for a native form, handles the question. The canonical fastmcp pattern in the `build-mcp-server` skill of Anthropic's `mcp-server-dev` plugin calls `ctx.elicit` inside `try`, proceeds only when `result.action == "accept"` and `result.data` is true, and catches `CapabilityNotSupported`, which is thrown when the client doesn't advertise elicitation.

```python
from fastmcp import Context
from fastmcp.exceptions import CapabilityNotSupported

@mcp.tool
async def delete_all(ctx: Context) -> str:
    try:
        result = await ctx.elicit("Delete all items? This cannot be undone.", response_type=bool)
        if result.action == "accept" and result.data:
            await do_delete()
            return "Deleted."
        return "Cancelled."
    except CapabilityNotSupported:
        return "Confirmation required. Ask the user to confirm deletion, then retry."
```